**Our Claude admin keeps asking me for "the ARN". I have a policy file ready but no key yet. How do I get from one to the other with the AWS CLI?**

Save the customer-managed encryption key (CMEK) policy as `key-policy.json`, then create the AWS KMS key with it:

```bash
aws kms create-key \
  --region <REGION> \
  --description "Anthropic CMEK" \
  --key-usage ENCRYPT_DECRYPT \
  --policy file://key-policy.json
```

Put the key's region in place of `<REGION>`. Any AWS commercial region is accepted, and `us-east-2` has the lowest latency.

The value your admin wants is `KeyMetadata.Arn` in the command's output. Copy it and send it over, since whoever adds the key in Claude needs that ARN.